**Routing each team to its own upstream**

When different teams should send inference to different places, the Claude apps gateway can decide by identity provider (IdP) group membership. Define an upstream per team and restrict each to that team's groups, and developers outside those groups won't reach it.

```yaml
  - name: bedrock-search
    provider: bedrock
    region: us-east-1
    auth: {}
    groups: [search-eng]
```

The restriction is the upstream's `groups` list, supported when all replicas run Claude Code v2.1.314 or later.